**Reading the tiny labels on a sewing pattern**

Hobbyists using Bea's sewing app photograph an entire pattern sheet and ask which pieces to cut for their size. The app sends the photo to Claude Haiku 4.5 (`claude-haiku-4-5-20251001`) through the Messages API, and the small printed size markings often come back wrong.

Text that matters must be legible and not too small in the image. Two steps can degrade it: an oversized image might be resized, and heavy JPEG compression can make lettering difficult to read. Claude Haiku 4.5 is on the standard tier, which downscales images beyond a 1,568 px long edge or 1,568 visual tokens (28×28-pixel patches).

Bea should consider pre-resizing, cropping, or both. A crop to one pattern piece with its markings helps, but she should avoid cutting away key visual context, such as the piece's outline, solely to enlarge the print.